**Which resolution to try when clicks are unreliable everywhere**

If a desktop agent built on the Claude API misses often and the misses show no pattern, such as a constant shift or confusion between similar buttons, the screenshots probably have too few pixels. Too low a resolution is the likely cause of consistently poor click accuracy with the computer use tool. Change the resolution to a known starting point and test again. The value recommended as that baseline is 1280x720.